**`workspace.added_dirs`**

`workspace.added_dirs` is an array in the JSON session data that Claude Code passes on stdin to a status line script, the shell command that draws the custom bar at the bottom of the interface. It lists the additional directories added to the session with `/add-dir` or `--add-dir`. If none have been added, its value is an empty array.

```json
{
  "workspace": {
    "added_dirs": []
  }
}
```